Renee wants to print a wall bracket to hold a heavy stand mixer bowl above her bakery counter, and she worries it could snap. Her plan was to hang a bag of flour on it and hope.

Claude 3D Builds (beta, on Pro, Max, and Ultra plans) offers stress tests, which estimate whether a part might bend or break under a load. She adds one by asking in the chat.

The result has limits. A stress test looks at one part at a time and doesn't account for joints, tipping, or sudden impacts. It may also not fully reflect a print's infill, meaning how solid the inside of the print is. Passing doesn't guarantee that the bracket holds. Because a falling bowl could injure someone, Renee should have a qualified person review the design.